The `CHANGELOG.md` shipped with each new release of self-hosted Claude Managed Agents is where an operator looks for changes to workload authorization grants (WAG) before upgrading. Grants are a beta feature in which the server signs a short-lived JWT identifying an agent and trades it at an authorization server for an OAuth access token. Reading the changelog is the first of two duties. The second is to tell the administrator of every authorization server involved about the grant changes that the new release brings.